An untested rule set is about to go live at a board-game publisher. The developer wants a week in which the rules judge staff prompts without stopping anyone, and she reaches for the most permissive-sounding setting.

In Inference hooks, the Claude Enterprise feature that holds prompts and tool calls for a verdict from an AI security server, that would be a mistake. With **Enforce verdicts** on and **Mode** set to **Allow the request**, a deny from her server still blocks the request.

**Allow the request** describes only what happens when no verdict arrives. It means fail open: while the server is unreachable or verdicts time out, the request goes on to the model without inspection.

What she wants is **Shadow mode**, in the same **Mode** dropdown. There the server receives the checked items and returns verdicts, and a deny blocks nothing.